**Q: I figured I'd use a `prompt` hook so an LLM could judge each shell command a skill runs on load, maybe async to keep things quick. Will that work with `PreSkillShellCommand` in Claude Code?**

Neither part will. If you configure a `prompt` or `agent` hook on `PreSkillShellCommand`, Claude Code can't run it and blocks each command the hook matches, so nothing gets judged. An async hook has a different problem: it can't block.

For a hook that has to block injected commands, the shell commands that run while a skill loads, choose a `command`, `http`, or `mcp_tool` hook that isn't async. The event requires Claude Code v2.1.332 or later.